A data analyst has been asked to attribute AI coding spend to individual people and sessions. She needs to know what Claude Code records about money and which fields come with each figure.

Claude Code's telemetry emits a metric named `claude_code.cost.usage`. It is a COUNTER measured in USD, described as "Cost of the Claude Code session". Each data point carries `user.id`, `session.id` and `model`, which identify who spent, in which session and on which model. Resource attributes identify the sender. The sample console output in Kashyap Coimbatore Murali's Claude Code ROI guide includes these lines:

```
=== Resource Attributes ===
{ 'service.name': 'claude-code', 'service.version': '1.0.17' }
===========================
```

```
  descriptor: {
    name: 'claude_code.cost.usage',
    type: 'COUNTER',
    description: 'Cost of the Claude Code session',
    unit: 'USD',
    valueType: 1
  },
```

In that sample, the data point has `model` set to `claude-4-sonnet-20250514` and a value of 0.000297.